A used-camera price scout searches the web for listings. When its long conversation was summarized, the reply held search-related blocks beside the summary, and the developer is unsure how much of it to carry forward.

Only the summary goes forward. The scout uses threshold compaction (beta) on a message thread, an append-only Claude Messages API conversation that must be restarted as a new thread after compaction. The first message of the create request is an `assistant` message containing the `compaction` block and nothing else. Server tool blocks from that response are left out, along with every earlier message.

The summary covers the whole conversation, including the new messages of the request that reached the trigger, such as `tool_result` blocks, so resending them is unnecessary. Keep the `compact_20260112` edit (`pause_after_compaction: true`) and the headers `message-threads-2026-08-12` and `compact-2026-01-12`. Availability covers the Claude API, Claude Platform on AWS, and Claude in Microsoft Foundry.